A portion of an organization's Anthropic commitment can go toward buying an AI coding platform on Claude Marketplace, provided the organization is eligible. The listing asks prospective buyers to get in touch with the team to work out the right path for their organization. The product bought this way, through Claude Marketplace, is Grok Build.